To confirm a Pinecone index's dimension and how many vectors it holds, a program first waits for the index to initialize and then connects to it. The March 14, 2024 Claude Cookbook notebook on Claude RAG (retrieval-augmented generation) agents with LangChain v1 follows that order in Python with pinecone-client 3.1.0, where `pc` is the Pinecone client:

```python
while not pc.describe_index(index_name).status["ready"]:
    time.sleep(1)
index = pc.Index(index_name)
index.describe_index_stats()
```

The loop sleeps one second at a time until the index is ready. The final call, `describe_index_stats()`, printed fields including `dimension` (1024) and `total_vector_count`.